Up to $500/month is the largest amount of monthly API credits listed for any Claude plan, and it belongs to Team. Among individual plans, Ultra subscribers get $200/month and Max subscribers get $100/month, while Free and Pro get none. Neither self-serve nor sales-assisted Enterprise has the benefit. Anthropic's pricing page labels this feature, monthly API credits, as new.